Two engineers building a grain-elevator inventory assistant disagree. Their team wants AWS to be the only party that processes prompts and responses. One engineer argues that Claude Platform on AWS meets that goal, since it authenticates through AWS and bills through AWS Marketplace.

It doesn't. Anthropic operates Claude Platform on AWS and is the data processor for inference inputs and outputs, while AWS processes billing and identity metadata. When AWS must be the sole data processor, the fitting product is Claude in Amazon Bedrock (`bedrock-mantle`), which AWS operates and which serves the Messages API at `/anthropic/v1/messages`.

Choosing Bedrock has consequences. Features follow the Amazon Bedrock release schedule, whereas Claude Platform on AWS typically gets them the same day as the Claude API, with some limitations. The data retention requirement for Covered Models, such as Claude Opus 5.6, applies on both platforms.